"Read the uploaded timetable, look up public holidays online, patch the schedule repo and open a pull request." That is the brief for a bus-arrivals app's agent, and the developer wants to know before the first run whether the setup can deliver it.

A Claude Managed Agents config is viable when it survives a clause-by-clause walk through the job:

- Every action maps to an enabled tool or MCP server. Looking up holidays needs `web_search` or `web_fetch` set to `enabled: true`, and opening the pull request needs the GitHub MCP server, since a repo mount alone can't do it.
- Every MCP server and repo mount has its credential.
- Every external host is reachable under the environment's networking choice.
- Every referenced file, repo or dataset is mounted, including the timetable.
- "Done" is checkable.

Any gap should be resolved before the config is used.